When a game studio cancels a prototype, its tools programmer wants a cleanup job to clear the related Claude Enterprise material. Today a producer messages each team member and asks them to tidy up manually.

The Compliance API supports removal through the scope `delete:compliance_user_data`. A Compliance Access Key holding it can delete four kinds of user content: chats, files, projects and code artifacts.

To set this up, the organization's primary owner or an organization owner opens the API settings page in claude.ai, clicks **Create key** in the **Keys** section, and selects `delete:compliance_user_data`. It is the only one of the four compliance scopes that deletes; the others grant reads.

Deletion with this scope is permanent. The studio should handle the key like a production database credential, keeping it in a secrets manager and out of source control.